A medical director at a biotech company wants to see how well a treatment works in people who took it as intended, apart from those who skipped doses or missed their assessments.

That view comes from the Per-Protocol (PP) population, as defined in Section 9.3 of the protocol generated by Anthropic's clinical-trial-protocol skill (anthropics/life-sciences). It covers participants who completed the study per protocol without major protocol deviations. To be included, a participant must have received at least a set percentage of planned intervention doses (the skill's example is ≥80%), completed all required efficacy assessments, and had no major protocol deviations affecting efficacy. The protocol has to specify what counts as a major deviation.

The PP population provides an estimate of the treatment effect under ideal adherence. Its role is supportive efficacy analysis, so the director reads it alongside the primary analysis, which uses the Intent-to-Treat population or a modified version if specified.